A data analyst with little infrastructure experience asks Claude to help get her morning digest working, and she worries that it might make up a setting name that merely looks plausible. The CLAUDE.md file of the Daily brief quickstart (anthropics/claude-quickstarts) addresses this in its first instruction. When a user asks to set the project up, get it working or debug it, Claude is told to invoke `/claude-api` first.

That command loads the Claude Managed Agents reference, which covers deployments, memory stores, vaults, webhooks and permission policies. The file tells Claude to use this reference as the source of truth for any field it edits, and adds: "Don't guess field names." The next instruction is to walk through the README's Quickstart in order, starting with the Slack app.